Getting an answer from Claude with no up-front reasoning is possible in one Claude Platform product only, and even there only on select models. That product is the Messages API, where `thinking.type` takes an off value specific to the model, for example `"between_tools"` on Claude Sonnet 5.5 at `high` effort or lower. Work moved to Managed Agents loses this option, because thinking stays on there at all times. Effort is what to adjust in Managed Agents.